**A `503` just means the server was down and nothing got through, right? Mine has `error_code: "registration_pending"`.**

This one means that your files got through. The Plugins API stored them, but the server did not finish registering the new version's skills with claude.ai, which is the step that makes them usable by members. Only an upload to a plugin that is not pinned can return this error. A plugin becomes pinned when you set its `served_version_id`.

Uploading the same files once more runs the registration again, at a cost. It stores one more identical version, and that version is normally served at once. Members can then lose the plugin because of content scanning.